When a SaaS API needs rich forms or pickers, or a local desktop app needs UI inside the chat, the recommended shape is a Model Context Protocol (MCP) server that adds interactive widgets, known as an MCP app. The SaaS case is deployed remotely. The desktop case ships as MCPB, a local server packaged with its runtime so users need no Node or Python installed. Each case gives every action its own tool. The recommendations belong to the decision matrix of Anthropic's `build-mcp-server` skill in the `mcp-server-dev` plugin.